**Moving from reference-only tool changes to full definitions in messages**

An integration that already adds and withdraws tools by name through `mid-conversation-tool-changes-2026-07-01` may later need to send whole tool definitions in system messages. That beta capability of the Claude Messages API comes from a different header, and the new header handles by-reference `tool_addition` and `tool_removal` too, so it can replace the old one rather than join it. Check the platform first: Amazon Bedrock and Claude Models on Google Cloud (Google managed) are listed only for the older header. Elsewhere, the Python call to `client.beta.messages.create` needs just `betas=["inline-tools-2026-09-15"]`.